**Q: Quick one: when extracting structured data from an image with LlamaIndex and `AnthropicMultiModal`, can I see what the model actually wrote before it becomes an object?**

The Claude Cookbook's LlamaIndex multi-modal notebook (Python, March 8, 2024) shows that. Its `MultiModalLLMCompletionProgram`, the LlamaIndex class that turns an image and a prompt into a Pydantic object, was built with `verbose=True` passed to `from_defaults`. When the program was called with `response = llm_program()`, the raw JSON answer was printed after the prefix `> Raw output:`:

```
> Raw output: {
  "fund": "ARKK",
  "tickers": [
    {
      "direction": "Buy",
      "ticker": "TSLA",
      "company": "TESLA INC",
      "shares_traded": 93664,
      "percent_of_total_etf": 0.2453
    }
  ]
}
```